**Connect, execute or delegate from a plugin**

A team packaging a Claude Enterprise plugin might want Claude to read from a CRM, run a terminal program, or pass a subtask to a specialist. Each need has its own component type. Access to another system's tools and data comes through a Model Context Protocol connection, known as an MCP server. Letting Claude run a command-line program means including a CLI. Splitting off part of a task to a helper assistant with separate instructions calls for an agent.